**Worked example: sorting the claims about CoCounsel**

Anthropic's case study of Thomson Reuters contains several statements about CoCounsel, the company's AI platform for legal and tax professionals, which is powered in part through Claude in Amazon Bedrock. The statements differ in who makes them and in whether they describe the present or the future. This exercise sorts them.

**A vendor's standard.** Thomson Reuters CTO Joel Hron said that wrong advice carries substantial risk, so the company's quality thresholds are "extraordinarily high." He also described the Anthropic partnership as exceptional, saying its guidance and support helped engineering teams maximize the models. These are the CTO's own assessments.

**A customer's description.** Greg Siskind, Founder of Siskind Susser PC, called CoCounsel "Outstanding" and compared it to an associate lawyer who accepts an endless number of delegated tasks and delivers them in minutes. This is an analogy from a user.

**A customer's estimate.** Pete Mayolo, Owner and President of Mayolo and Associates, said that from a time-saving perspective he could easily see CoCounsel "cutting the time in half, maybe even more." The phrase "can easily see" marks it as his expectation, and it should be cited that way.

**A customer's prediction.** Colin Calvert, Partner at Fisher Phillips, said CoCounsel "will become a foundational tool for our firm" and called its efficiency staggering.

**A forward-looking statement.** Thomson Reuters had recently acquired Materia AI. The case study said the acquisition would help bring agentic AI to CoCounsel for Tax, Audit, and Accounting customers. The acquisition had already happened, while the agentic capability was described as still to come.